`~/.claude/feedback-bundles/` contains Claude Code feedback and bug-report archives, and deleting it loses any you have not yet sent to your Anthropic account team. `~/.claude/feedback/drafts/` is a separate path; removing it loses Claude-drafted feedback you have not sent. Deleting `~/.claude/skills/.trash/` or `~/.claude/plugins/.trash/` ends the chance to recover synced skills and synced plugins that Claude Code removed.